A wedding photographer making a studio ad with Claude has several decisions ahead: which model, what resolution, and whether an edited picture is good enough. She would rather pick from a list than read paragraphs of options.

The `quickdesign` skill, which instructs Claude in using the `quickdesign` media CLI, calls these moments choice gates. They include the model picker, transition style, resolution, and whether to approve, regenerate or cancel a Nano Banana image edit. At each one, the skill tells Claude to call the `AskUserQuestion` tool with a structured option list instead of writing free-form prose.

Ordering is specified too. Claude's recommendation goes first in the list and carries the marker `(Recommended)`. When the photographer reaches the resolution decision, the top option is the one Claude suggests.